`client.messages.create` in the TypeScript SDK accepts an uploaded PDF or text file through a `document` block whose source is a Claude Files API file. The block sits in the user content beside a text block with the instruction. Here `uploaded` is the result of an earlier `client.files.upload` call, and the answer is gathered from the text blocks of `response.content`.

```typescript
const response = await client.messages.create({
  model: "claude-opus-5-6",
  max_tokens: 16000,
  messages: [
    {
      role: "user",
      content: [
        { type: "text", text: "Summarize the key findings in this report." },
        {
          type: "document",
          source: { type: "file", file_id: uploaded.id },
          title: "Q4 Report",
          citations: { enabled: true },
        },
      ],
    },
  ],
});

for (const block of response.content) {
  if (block.type === "text") console.log(block.text);
}
```